During review, an engineer at a used-book marketplace notices that the settings for login with Claude accounts would trust tokens from every workload in the company's Kubernetes cluster, nightly report jobs included. The app uses signing in with Claude (beta) and authenticates with a client assertion, a signed JWT that the identity provider issues to the back end. Which tokens count is set on the app's **Client authentication** tab in the Claude Console. A **Subject pattern** is matched against the token's `sub` claim, or claim conditions can be set under **Advanced match options**. `auth.claude.com` accepts any token from the identity provider that matches, so a broad rule lets unrelated workloads pass as the app. The fix is to make the match as narrow as the back end allows, then click **Save**.